**Q: I assumed the policy-monitor skill in the privacy-legal plugin only marks a gap REQUIRED when the privacy policy flatly contradicts what we do. Is that right?**

That is only half of it. In sweep mode, where the skill (from the GitHub repository anthropics/claude-for-legal) scans saved privacy outputs against the current policy, a flagged gap is a REQUIRED update in either of two cases. The first is a contradiction: the policy makes a commitment that the reviewed output contradicts. The second is absence: the processing is occurring and the policy has no coverage of it at all. The skill's reasoning is that leaving the policy unchanged in these cases creates a material misrepresentation. The classification is a draft for attorney review, and a human approves any change to the policy.